Every file gets an allow verdict from an AI security server that approves unknown frame types and has no file frame rules yet. Allowing unrecognized frames is the recommended forward-compatible behavior in Inference hooks (Claude Enterprise only), so a correctly written server can end up in this state. The order of work matters: add handling for the file frame, and only then have an Owner enable **Check files**.